`Lever | Type (free win / tradeoff) | Savings ceiling | Data source (measured / usage logs / code estimate)` is the required column set for the ranked shortlist table in a Claude API cost-optimization report (`/claude-api cost-optimize`). A free win lowers cost without lowering output quality, while a tradeoff exchanges cost for intelligence. The savings ceiling is written in the unit tier that the available data supports, and the last column says where the figure came from.